**Half my team doesn't have Opus access on their own accounts, so I figured I can't choose it for our Claude Tag channel. And will I have to update the setting whenever a new model comes out?**

Individual access isn't what decides it. The Claude Tag **Model** picker offers the models your organization allows, for example Opus and Sonnet models, whatever access a given member has personally.

As for updates, the picker includes model families as well as specific models. Set the channel, workspace, or organization to a family, and sessions start on the newest model in that family that your organization allows. When your organization gets a newer one, the scope moves to it without anyone touching the setting.